Kwame leads platform engineering at a furniture retailer. His organization's default Claude Code configuration already holds several rules, and he wants to add one more. His draft request contains only the new rule, on the assumption that it will be merged in.

That assumption would drop the existing rules. The body parameter of `POST /v1/organizations/claude_code/managed_settings/rbac_group_default` is `settings`, a JSON object holding the whole document of Claude Code managed settings, and it replaces any stored document. Kwame has to send the full set, old rules and new, each time. After this body is sent, the stored document contains only the one deny rule:

```json
{
  "settings": {
    "permissions": {
      "deny": ["Read(./.env)"]
    }
  }
}
```

The endpoint is part of the Claude Code Managed Settings API, in beta for Claude Enterprise organizations only. It requires `anthropic-beta: ce-claude-code-managed-settings-2026-10-06` and an organization-level Admin API key with the `write:claude_code_managed_settings` scope.